**Q: Just finished my course project with Claude, and it went pretty differently than I pictured! Is there a recommended way to look back on it before I move on?**

Claude Academy's "AI Fluency: Framework Foundations" course suggests a short reflection after you run Description-Discernment loops, the repeated cycle of describing a task to Claude, judging the result, refining it and adding your own judgment. Consider three things:

- What patterns did you notice in the types of descriptions that led to the best outcomes?
- Which took more effort from you, Description or Discernment, and why do you think that was?
- How did the actual execution compare with your initial plan from Lesson 5, and what adjustments did you make along the way?

The third question fits your situation directly, so have your original plan open when you answer it.